One bottom-line net profit number is the goal of the QuickBooks quarterly query in the tax-season-organizer skill, from Anthropic's small-business plugin, so multiple income or expense categories get added together. The data comes from a Profit & Loss report that begins on January 1 and ends when the latest completed quarter does. Three fields are captured: `Total Income` for gross revenue, `Total Expenses` for all operating expenses, and the difference on which tax is calculated, `Net Ordinary Income`.